Picking tools first got a marina's developer nowhere. He listed abilities for a berth-assignment agent and could not tell which ones it needed, because nobody had yet said what the job was.

The onboarding flow for Claude Managed Agents, started with `/claude-api managed-agents-onboard`, begins with a description of the task, ahead of any configuration. The description answers two things: what the agent should do, and what starts it, whether a person, an event or a schedule. His version reads: "When a skipper's arrival request comes in, match the boat to a free berth and draft a reply." That trigger is an event.

He gives the answer in full. The agent config (tools, skills, model, system prompt) is then drafted from it and shown as a proposal to react to, with at most one batched follow-up for true gaps.